**Is compaction with preserved thinking offered on cloud platforms?**

Yes, in beta. A team running a supported model such as `claude-sonnet-5-5` through Microsoft Foundry, Amazon Bedrock, Claude Platform on AWS or Claude Models on Google Cloud (Google managed) can have older messages summarized while the thinking in later turns stays valid, and so can a team calling the Claude API directly. All five platforms carry the same beta status for this feature. The beta header that goes with it is `compact-2026-09-04`.